**`PreToolUse` hook with a `Bash` matcher in Claude Code**

A `PreToolUse` entry with `"matcher": "Bash"` in settings.json makes Claude Code run a hook script before every Bash tool call:

```json
{
  "hooks": {
    "PreToolUse": [
      {
        "matcher": "Bash",
        "hooks": [
          {
            "type": "command",
            "command": "~/.claude/hooks/filter-test-output.sh"
          }
        ]
      }
    ]
  }
}
```

The example script, which trims test output to its last 100 lines, requires `jq` to be installed. Create its folder with `mkdir -p ~/.claude/hooks`, save the script there as `filter-test-output.sh`, and make it executable with `chmod +x ~/.claude/hooks/filter-test-output.sh`.